A plant-nursery chatbot's developer, new to the Anthropic Go SDK, meets a Claude API request value that may take one of several forms. To be safe, they start filling in two of the forms at once.

That value is a request union. The SDK models it as a struct with one field per variant, each prefixed with `Of`. Only one of those fields can be non-zero, and the non-zero one is what gets serialized, so the second assignment has to go. An illustrative union shows the layout and tags:

```go
type AnimalUnionParam struct {
	OfCat *Cat `json:",omitzero,inline"`
	OfDog *Dog `json:",omitzero,inline"`
}

animal := AnimalUnionParam{OfCat: &Cat{Name: "Whiskers"}}
```

Before assigning a variant on a union that other code built, the developer can call `param.IsOmitted()` on a field to check whether it is already set.